A growth manager at a subscription app has two ideas for next month: show two versions of the pricing page to different visitors, and switch everyone into a new feature automatically. Both feel routine, so she asks legal for a sanity check.

The `is-this-a-problem` skill in the product-legal plugin of Anthropic's GitHub repository anthropics/claude-for-legal lists both in its table of traps, questions that look fine but may have a twist. For the A/B test, differential pricing by segment can implicate consumer-protection and anti-discrimination regimes. The catch: "Are both arms seeing the same price for the same thing? How are users assigned to arms?"

For auto-enrollment, default-on behavior for users who previously opted out can implicate consent and consumer-protection rules. The catch: "Does this respect existing preferences?" If an answer suggests a real issue, Claude flags it and routes it for research rather than concluding from the question alone.